**`transcripts` in a Safety Case**

`transcripts` is the field of a Safety Case that lists its flagged messages. A Safety Case is a case that Anthropic sends an organization to investigate and respond to within 7 calendar days, and the Safety Cases API (in beta, part of the Compliance API on Claude Platform) returns it. Every entry in `transcripts` carries an `item_id`, and sending that ID in a message read retrieves the message. Reading those messages is how a team investigates the case.

```json
"transcripts": [
  {
    "item_id": "msg_01XFDUDYJgAACzvnptvVoYEL",
    "user_profile_id": null
  }
]
```